During testing, an internal auditor at a retail chain finds a broken review step and wonders whether it is bad enough to belong in the most serious category of control problems. He needs the threshold in precise words.

Anthropic's finance plugin includes an audit-support skill for SOX 404 work, and it defines that category, the material weakness, as "a deficiency, or combination of deficiencies, such that there is a reasonable possibility that a material misstatement of the financial statements will not be prevented or detected on a timely basis."

The wording gives him three things to examine. Several deficiencies can qualify together, not only a single one. The likelihood standard is a reasonable possibility. The concern is a material misstatement that escapes timely prevention or detection. The skill notes that auditors ultimately assess materiality, and that qualified financial professionals should review his assessment.